# Worked example: catching a member before the cap blocks them

An administrator of a Claude Enterprise organization wants to know, partway through June 2026, who is close to their spend limit. She uses the Python SDK with an Enterprise Admin API key, combining the Usage and Cost Analytics API with the Spend Limits API (Claude Enterprise only).

She begins with month-to-date spend, setting `starting_at` to the first of the month:

```python
client = anthropic.Anthropic()

cost_rows = client.beta.organization.analytics.cost.list(
    starting_at="2026-06-01T00:00:00Z",
    actor_types=["user_actor"],
    group_by=["actor"],
    limit=1000,
)

for cost_row in cost_rows:
    actor = cost_row.group.actor
    if actor is not None and actor.type == "user_actor":
        print(f"{actor.user_id}: {cost_row.cost.amount}")
```

Each member gets one row, and the biggest spenders come first by default. A row holds `group.actor.user_id`, `group.actor.email_address` and `cost.amount`, which is counted in minor units of `cost.currency`, such as cents.

Next she requests the effective limits, the caps that currently apply, for the two top spenders in one batch:

```python
effective_limits = client.beta.organization.spend_limits.effective.list(
    user_ids=["user_01AbCdEfGh", "user_01JkLmNoPq"], limit=100
)
```

In rows whose `scope.type` is `"user"`, she reads `scope.user_id`, `amount` and `period_to_date_spend`. Suppose the first member has spent `"45000"` of `"50000"` and the second `"30000"` of `"75000"`. The API cannot filter on closeness to the cap, so she divides `period_to_date_spend` by `amount` herself and gets 90 percent and 40 percent. With an 80 percent threshold, only the first member is flagged.

Three responses are open to her before that member is blocked: set a higher cap through `POST /v1/organizations/spend_limits`, approve the member's pending increase request if there is one, or get in touch with the member.